A streaming tool runner can fail once a backup model has taken over, while the non-streaming form works. Message threads bring different constraints: turns from a backup model go unstored, a backup model might be skipped by the API, and a thread can't mix requests that ask for backups with requests that don't. Both sets of conditions concern the `fallbacks` field, which turns on server-side fallback, the Claude API beta for retrying after a safety classifier's refusal.